The Activity Feed of the Compliance API can report a file's Microsoft Purview sensitivity labels, but it doesn't return `label_name`, the label name stored in the file. File metadata and chat messages can include that field. Even there it isn't guaranteed: files uploaded before December 9, 2026, have no `label_name`, and some newer files don't store one. Every label entry still has `label_id`, the label's GUID. Purview label reporting is in beta for Claude Enterprise organizations.